# Timeline: which model Claude Code uses, versions 2.1.196 to 2.1.201

Several consecutive releases of Claude Code, Anthropic's terminal coding tool, changed how a model gets chosen for a session, for a delegated task and for a gateway request.

**2.1.196: organization defaults.** Admins gained the ability to set a default model for their organization in the org console. A user who has not picked a model sees it in `/model` under the label "Org default" (or "Role default").

**2.1.197: Claude Sonnet 5.** This release introduced Claude Sonnet 5 and made it the default model in Claude Code. It came with a native 1M-token context window and promotional pricing of $2/$10 per Mtok (million tokens) through August 31. Access required updating to version 2.1.197.

**2.1.198: delegated work follows the session.** The built-in Explore agent stopped running on haiku and began inheriting the main session's model, capped at opus. Subagents (agents launched to handle delegated tasks) and context compaction started inheriting the session's extended thinking configuration, which the changelog credits with better output quality on delegated tasks.

**2.1.198: gateway routing.** Claude Platform on AWS, identified as `anthropicAws`, was added as an upstream provider for the gateway. A model-not-found response also began to advance the gateway's failover chain.

**2.1.201: harness reminders.** The single entry for this version concerned Claude Sonnet 5 again. Sessions on that model stopped using the mid-conversation system role for harness reminders.